A developer who wants a Claude Managed Agents session free of the agent's MCP servers may send an empty server list and receive a 400 error. The tool list explains it: when the request omits `tools`, the session inherits the agent's tools, including any `mcp_toolset` entry that references a server being removed. Two changes must arrive together in one session-creation request. First, supply a full replacement tool list with those `mcp_toolset` entries dropped. Second, clear the servers with `null` or `[]`. These are the `tools` and `mcp_servers` fields of `agent_with_overrides`.